**Explanation, setup and demonstration in Anthropic's introductory Claude Code webinar**

The material in Anthropic's webinar "Claude Code in an Hour: A Developer's Intro" can be sorted into three kinds: explaining the tool, setting it up and showing it at work.

The explanatory part looks at how Claude Code works under the hood. It also traces the path Claude Code took from autocomplete to autonomous agent, and considers what that change means for a developer's daily workflow.

Setup begins with installation, which the webinar presents as taking minutes. From there the topic is context, specifically how to give Claude Code the right context from day one. The session shows how CLAUDE.md, smart prompting and structured workflows contribute to a setup that is both persistent and aware of the project.

Demonstration comes as a live demo of one real development task, carried out end to end. Its stages line up with the kinds of work that Anthropic's webinar page says a developer can delegate to Claude Code directly from the terminal:

| Stage of the live demo | Work that can be delegated |
|---|---|
| Exploring code | Exploring codebases |
| Debugging | Fixing bugs |
| Testing | Writing and running tests |
| Shipping a commit | Committing code |

Anthropic attaches a condition to its description of this delegation. In the words of the webinar page, Claude Code does the work "all while keeping you in control at every step."